To convince a colleague that reasoning after each lookup can change an answer, a developer of a merchandise forecasting tool needs a worked case. A made-up one illustrates interleaved thinking, which is Claude's thinking between tool calls.

The user asks whether product MUG-7 will sell out before a reorder lands. Claude thinks and calls `get_record` for MUG-7, which shows a stock of 140 and weekly sales of 20, 35 and 61. In the version that thinks once, Claude immediately calls `get_record` for supplier SUP-2, learns that the lead time is 2 weeks, and says that stock should last. In the interleaved version, Claude first observes that sales are climbing, so an average would be too low. It makes the same supplier call, reasons that 2 weeks of this growth need more than 140 units, and answers that a sellout in the second week is likely.